**Q: Where do flashcards and exam forecasts get saved in the claude-for-legal law-student plugin?**

Both go under a `law-student/` folder in your working directory. Anthropic's law-student plugin keeps one flashcard deck per subject and files exam forecasts by class:

```
law-student/
├── flashcards/
│   └── [subject]/cards.md
└── exam-forecasts/
    └── [class]/
        └── forecast-[YYYY-MM-DD].md
```

Each subject's deck is a markdown file named `cards.md` at `flashcards/[subject]/cards.md`. Forecasts are versioned, with the date in the file name, at `exam-forecasts/[class]/forecast-[YYYY-MM-DD].md`. The bracketed parts are placeholders for the subject, the class and the date.